To stop a teammate's upload from reaching live agents the instant it lands, a production application has to state exactly which release of each Agent Skill it wants. Otherwise the Claude API falls back to the newest release, and any workspace member who uploads one alters production behavior right away. The fallback applies whenever a request leaves out the Skill's `version`, and setting `version` to a specific version, known as pinning, is the recommended practice for production.